**Q: What do I type in Adspirer to see how my Google campaigns did over the past month?**

Use the `/campaign-performance` command of the Adspirer Ads Agent plugin for Claude. Adspirer's own example names the platform and the time window:

```
/campaign-performance google_ads last 30 days
```

The command pulls performance metrics and pairs them with strategic recommendations. Although this example uses `google_ads`, the command is not limited to Google Ads, and it works across any platform you have connected. Adspirer supports Google Ads, Meta Ads, TikTok Ads and LinkedIn Ads.